**An error saying source dimensions could not be determined**

A Claude Messages API rejection stating that an image's source dimensions could not be determined is distinct from the message about an image that would be downsized. It arises when an image is marked as one that must not be resized and its size cannot be established, in which case the API refuses it. The marking responsible is `"transformations": { "oversized_image": "error" }` on the image content block.